Hana is a cloud architect whose company uses Claude Platform on AWS. A teammate sent her a command for connecting a workspace to their trace collector, but it points at `api.anthropic.com` with a bearer API key, and her shell holds AWS credentials.

On Claude Platform on AWS, the beta endpoint Add a Telemetry Destination Workspace is called at a regional host with a SigV4-signed request. It adds one workspace to the list of a telemetry destination, the target that receives spans:

```bash
curl https://aws-external-anthropic.$AWS_REGION.api.aws/v1/organizations/telemetry_destinations/$DESTINATION_ID/workspaces/$WORKSPACE_ID \
    -X POST \
    -H 'anthropic-version: 2026-10-21' \
    --aws-sigv4 "aws:amz:$AWS_REGION:aws-external-anthropic" \
    --user "$AWS_ACCESS_KEY_ID:$AWS_SECRET_ACCESS_KEY" \
    -H "x-amz-security-token: $AWS_SESSION_TOKEN" \
    -H "anthropic-workspace-id: $ANTHROPIC_AWS_WORKSPACE_ID"
```

The workspace being added is `$WORKSPACE_ID` in the path. The `anthropic-workspace-id` header takes a separate variable, `$ANTHROPIC_AWS_WORKSPACE_ID`.